**The `Dockerfile` in the Claude apps gateway AWS example**

The `Dockerfile` in `examples/gateway/aws` of the anthropics/claude-code repository defines the runtime image for the `claude gateway` binary. It bakes in `gateway.yaml`, meaning that the gateway's config file becomes part of the image that is built. The file is one of the reference artifacts for running Claude apps gateway on AWS with Amazon Bedrock as the upstream, and it is provided as a working example rather than a supported production deployment.